**Does the Claude cost analytics API honor my timestamps to the minute? I passed 09:45 as the start and I suspect it counted earlier traffic.**

It probably did count earlier traffic. The Usage and Cost Analytics API (beta) rounds `starting_at` and `ending_at` down before it reads anything. With `time_bucket_width` set, each end drops to a UTC bucket boundary. With no bucket width, each end drops to the hour, so 09:45 UTC becomes 09:00. With `1d` buckets, the same timestamp falls back to UTC midnight.

This matters most when you reconcile two queries, because identical timestamps can round to different windows. Choose a start and an end that neither query will shift. If one of the reads uses `1d` buckets, put both ends on UTC midnight.